# Walkthrough: a hand edit in a local Claude Desktop Code session

Suppose Claude Code, running in a local session in Claude Desktop's **Code** tab, mentions a source file in which you'd like to change one line yourself.

Click the path in the chat to open the file. In a local session, the file pane lets you edit files that are inside the session's working directory. You'll see no **Save** button, because edits save on their own by default. To decide for yourself when the change is written, open the pane's **⋯** menu and uncheck **Auto save**. After that, **Save** writes your edits and **Cancel** reverts them. The pane may warn that the file changed on disk. The warning gives you the choice of saving your edits over that version or discarding them.

Next, check the result in the integrated terminal without leaving the app. Press Ctrl+\` on macOS or Windows, or select **Terminal**:

```bash
git status
npm test
```

Both commands see the same files Claude is editing, since the terminal opens in the session's working directory. If you want a second tab, click **+** above the terminal, then **Terminal** if a menu opens.

Some files, `.mcp.json` and `.claude/settings.json` among them, are view-only in the file pane and must be changed in another app. Right-click the file's path in the chat, diff viewer, or file pane, and use **Open in** to send it to an installed editor such as VS Code, Cursor, or Zed. That menu also has **Show in Finder** (macOS) or **Show in Explorer** (Windows) for the containing folder, a **Copy** submenu with **Absolute path**, **Relative path**, and **Filename**, and **Attach as context**, which adds the file to your next prompt.